**Granting and revoking space permissions in Confluence Cloud**

Giving a user or group a permission on a Confluence Cloud space, or taking it away, is done through the v1 API, using the space key in the path. According to the endpoint reference in Anthropic's confluence-api skill (claude-tag-plugins repository), the grant request says who receives the permission and which operation on which target it covers. The body and the two calls are:

```
{"subject":{"type":"user"|"group","identifier"},
 "operation":{"key":"read"|"create"|...,"target":"space"|"page"|"blogpost"}}

Grant:  POST   /rest/api/space/{key}/permission
Revoke: DELETE /rest/api/space/{key}/permission/{id}
```